An in-house litigator has inherited thirty disputes from a departing colleague, and each one was recorded differently. She wants a single routine that carries a case from the day it arrives to the day it ends.

The Litigation Counsel Plugin (`litigation-legal`) in Anthropic's claude-for-legal repository covers that lifecycle with five skills. `matter-intake` asks the same intake questions every time, then writes the matter file and a row in the log, `_log.yaml`. `portfolio-status` rolls up risk, deadlines and staleness across that log. `matter-briefing` gives a deep read of one matter from its file and history. `matter-update` appends a structured event and refreshes `last_updated` in the log. `matter-close` archives the matter and captures its outcome.

```
/litigation-legal:matter-intake
/litigation-legal:portfolio-status
/litigation-legal:matter-briefing [slug]
/litigation-legal:matter-update [slug]
/litigation-legal:matter-close [slug]
```

Each output is a draft for attorney review.